The `send_to_user` tool in a Claude Fable 5 agent is reserved for user-facing content, the messages that a person must read exactly as written while a task is still running. Narration and internal reasoning should not be routed through it. Calling the tool too often for material that is not meant for the user defeats its purpose.